**Q: To save money I want my agent to hop to a cheaper Claude model for easy steps. Is there a header or message type that keeps the cache across the hop?**

There isn't one. Prompt caches on the Claude API are model-scoped, so a model switch invalidates the tools, system and messages caches together. Tool changes, system prompt changes and effort changes have cache-preserving forms on supported models, but switching models has none.

Change the architecture instead. Run the main loop on a single model so its cached prefix keeps being read, and spawn a subagent on the cheaper model for the sub-tasks that don't need the main one.